An elevator-maintenance firm set up its own storage and key when it joined a service-report generator. The vendor now intends to shift the firm to the route that most customers use, and an engineer expects the storage to follow along automatically.

It doesn't follow. When a platform moves traffic off Enterprise Frontier Safeguards (EFS) on Claude Platform, requests go through the workspace without EFS, and that workspace uses neither the customer's bucket nor the customer's key. Its own settings for storage, retention and Anthropic Human Review apply instead. The firm's bucket and key stay attached to its linked workspace, which is the workspace linked to its user profile. Because this firm holds its own bucket, the vendor asks it before moving any traffic. After that conversation, the engineer reroutes the requests and keeps sending the firm's user profile ID.